One download covers every customer you need to check, until Anthropic publishes something newer. At that point, fetch the new file and rerun the comparison for the customers ("end customers") who had no match, because the contents change over time. Each release is a whole CSV file and carries an ID prefixed with `elst_`. Anthropic calls these releases versions of the eligibility list, which companies on Claude Platform use to check which end customers are eligible for zero data retention (ZDR).